Rosa teaches secondary-school geography and keeps a trading account for her savings. She would like to look into markets in other countries by typing ordinary questions, because clicking through screens after a long day of marking wears her out. The Claude marketplace on claude.com lists a plugin for this purpose, Webull, under the tagline "Your Global Multi-Asset Trading & Analysis Powerhouse". Its job is to connect a user's Webull account to Claude, so that the user can explore global financial markets through natural conversation. Since Rosa's account is with Webull, the plugin fits her case. She opens the Webull listing at https://claude.com/marketplace/plugins/webull and uses its "Add to Claude" link, which opens in a new tab.